**Q: Isn't a collaborative multi-agent system just a hierarchical one where the supervisor is more hands-off?**

No. Anthropic's "Building Effective AI Agents" guide says the key differentiator is where coordination comes from: in a collaborative system it emerges from the agents' interactions rather than being imposed by a central authority. Hierarchical systems rely on central control by a supervisor agent, while collaborative ones emphasize peer-to-peer interaction. Multiple specialized agents operate as autonomous entities and work together in real time, sharing information and coordinating actions to reach outcomes that exceed what any individual agent could achieve. The guide likens this to human teamwork, where specialists contribute expertise while staying aware of the broader objective.